Work on a block of flats is nearly over, and Marco, who supervises it as works director, has lost track of which final papers have arrived and which the contractor still owes.

What he needs is a closure checklist, and the Plintify plugin for Claude covers it in the skill `chiusura-cantiere`. The listing describes the list as the direttore dei lavori (the works director) and the impresa (the contractor) keep it. Its layout is one row per document. Among the documents named are the agibilità with its attachments and the dichiarazioni di conformità degli impianti, the declarations of conformity for the building systems. With that layout, each paper Marco is chasing has its own line, in the form that both he and the contractor use for closing a site.